Ingrid closes the books on the second day of each month and later finds that last month's per-employee token counts have shifted slightly. Her figures come from the legacy Claude Enterprise per-user report, `GET /v1/organizations/analytics/user_usage_report`, read with an API key that has the `read:analytics` scope.

The data is typically refreshed every 4 hours, but a refreshed value is not yet final. Values can be revised as late events arrive and reconciliation runs, until about 7 days after the end of the calendar month in which the usage falls. Usage on October 1, for example, can change until about November 7. Ingrid can treat her early pull as provisional and fetch the month again once that window has passed. If her team writes a new integration, it should use `GET /v1/organizations/analytics/usage` in the Usage and Cost Analytics API.